# Design note: layering controls around Claude Desktop

**Problem.** Our Claude Desktop settings come from the Enterprise Admin Console, and we run model requests through our own inference provider. We need controls that hold even after a user stops using the console's settings.

**Approach.** Three kinds of control survive that situation, and each one acts at a different point.

*Device management.* We deploy `forceLoginOrgUUID` in a machine-level managed profile, on Claude Desktop 2.37337.0 or later. It limits standard Claude Desktop sign-in to our organization. One limit applies: where a profile selects the Claude API, this key by itself leaves **Sign in with Claude Console** unrestricted, so that sign-in has to be limited to our organizations separately.

*Network.* The firewall or secure web gateway blocks every inference endpoint except our provider's. Two hosts can't simply be blocked, because Claude Desktop needs them:

```text
api.anthropic.com
claude.ai
```

We apply tenant restrictions to these hosts, which limit them to our own Claude organizations. The organization that uses the admin console must be among those allowed.

*Inference provider.* The provider's access policies define who may send it model requests. This control doesn't depend on Claude Desktop's state: it applies no matter which app or configuration sends the request.

**Summary of responsibilities.**

| Layer | Where it is set | What it limits |
|---|---|---|
| Device | Machine-level managed profile | Standard sign-in and user-added providers |
| Network | Firewall or secure web gateway | Reachable endpoints and allowed Claude organizations |
| Provider | Provider's access policies | Who can send model requests |